When a developer using the Zoom plugin from `anthropics/knowledge-work-plugins` needs orchestration patterns, the `../examples/` folder is the place to look, but it is not canonical for path names. Discovering which endpoints the Zoom Number Management API offers is the job of a different file, whose methods and paths are generated from the official Zoom API Hub `paths` object. That inventory file is `skills/rest-api/references/number-management.md`.